Two students at a hackathon are building a wind-farm siting agent whose terrain tool runs for six minutes. They want the agent to acknowledge the job immediately and report later. One of them installed the SDK months ago and hasn't updated it.

Async tools on the Claude API fit, since they let an application answer a slow custom tool call right away and deliver the result when it's ready. The team should confirm the prerequisites first.

The model has to be one that supports async tools. The application also needs its own tool loop, the code that receives Claude's `tool_use` blocks and sends back `tool_result` blocks. Finally, requests sent through the SDK or the CLI need the latest version, so the old installation needs an upgrade.

With those in place, the first change to the loop is declaring the wait tool, type `wait_20261101`, in `tools`.